**Sandbox `reason` `unknown` (Claude Desktop SSH sessions)**

`unknown` is the sandbox status `reason` for the case where Claude Code on the SSH host gives no answer that Claude Desktop can read. Claude Desktop 2.26454.0 or later asks whether the policy's sandbox is turned on and running, and this result produces no message in the session. To learn the sandbox's state, ask Claude in a session on that host to run the two commands documented under "Check that sandboxing works".